To have users of Claude Desktop on 3P (third-party) with Microsoft Foundry sign in through the OS identity broker, the administrator prepares the Entra ID app registration in two ways. The broker redirect URI for the platform goes under **Mobile and desktop applications**, and the **Allow public client flows** setting is turned on. Both are requirements of the broker flow, which is active when `inferenceFoundryAuthFlow` has the value `broker`.